An online bookstore runs dozens of services in one Kubernetes cluster, and only the review summarizer should reach the Claude API. To get things running quickly, a developer put a wildcard in the access rule, and now wants to tighten it.

In Workload Identity Federation with Idira Secure Workload Access (SWA), a federation rule decides which workloads get access. Its `subject_prefix` field is matched against the SPIFFE ID, the identity that SWA assigns a workload. To admit only the summarizer, set the field to the full ID:

```json
"match": {
  "subject_prefix": "spiffe://prod.example.com/k8s-nodegroup/ns/my-namespace/sa/my-service-account",
  "audience": "https://api.anthropic.com"
}
```

Reserve `*` for the case where part of the ID changes. The default Kubernetes template is `spiffe://<trust-domain>/<node-group>/ns/<namespace>/sa/<service-account>`, filled in with the node group, the pod's namespace, and its Kubernetes service account.